**Two user messages that turn a slow call into an async one**

Acknowledging a slow custom tool call now and delivering its outcome later takes two `user` messages. The first marks `toolu_01` as running. After Claude calls `wait` (`toolu_02`, with `"input": {}`) and the work ends, the second answers both calls, leaving `status` off the outcome. In the latest Anthropic Python SDK, both join the history passed to `client.messages.create`, on a model that supports async tools such as `claude-opus-5-6`. Its `tools` list holds the custom tool and the wait tool.

```python
wait_tool = {"type": "wait_20261101", "name": "wait"}

sent_at_once = {"role": "user", "content": [
    {"type": "tool_result", "tool_use_id": "toolu_01",
     "content": "Started job 12. The tests are still running.",
     "status": "running"},
]}

sent_when_finished = {"role": "user", "content": [
    {"type": "tool_result", "tool_use_id": "toolu_02",
     "content": "A result arrived."},
    {"type": "tool_result", "tool_use_id": "toolu_01",
     "content": "227 passed, 1 failed: test_login"},
]}
```